One request out, with the API moving to a different model on its own if the first refuses: a developer on Claude Platform who wants that flow doesn't need to write the retry. The trade-offs are beta status and a restriction to permitted models when naming where the request may go next. The Claude API feature that behaves this way is server-side fallback.